**What is `HEAD /api/hello` in my gateway logs?**

When someone launches Claude Code, our LLM gateway logs a `HEAD /api/hello` that we never implemented. Do we need to support it? Some developers' machines don't send it at all.

That request is a connection-warming probe that Claude Code sends at startup to gateways using the Anthropic Messages format, the one selected with `ANTHROPIC_BASE_URL`. You don't have to implement it, and your gateway is free to reject it.

As for the machines that stay quiet, check their network setup. Claude Code leaves the probe out when an HTTP proxy is configured, and also when a client certificate is configured.